Strict tool use on Claude Platform (`strict: true` on a tool definition, which enforces the tool's JSON Schema on Claude's inputs) is HIPAA eligible. The eligibility carries a firm condition: protected health information (PHI) must not be included in tool schema definitions. A tool's `input_schema` can describe the shape of the arguments, but it cannot itself contain PHI.